Following a rebrand, a sales operations lead must update a folder of Word documents, PDFs, Excel sheets and PowerPoints. A plain find-and-replace has already burned him once by shortening the company's name inside contract language.

Claude's file creation feature handles batch edits across these file types in one pass, and the files keep their original formatting. Claude reads the context around each match, so the rules can have exceptions. It can keep "Acme Inc." formal in legal sections while changing it to "Acme" elsewhere, convert "Customer Success" to "Customer Experience" except in job titles, and update Euro prices to USD with proper calculations while preserving historical data.

He gives Claude the files, spells out each replacement together with its exceptions, and receives the updated versions back.